**Q: When I list the workspaces for a federation rule, do I only get IDs back, or names too?**

The example response for the Claude API's List Federation Rule Workspaces endpoint (`GET /v1/organizations/federation_rules/{federation_rule_id}/workspaces`) shows both. An item in `data` looks like this, with placeholder values:

```json
{
  "created_at": "2024-10-30T23:58:27.427722Z",
  "created_by_actor_id": "created_by_actor_id",
  "federation_rule_id": "federation_rule_id",
  "type": "federation_rule_workspace",
  "workspace_id": "workspace_id",
  "workspace_name": "workspace_name"
}
```

That makes six fields. The workspace appears as `workspace_id` and `workspace_name`, the rule as `federation_rule_id`, and `type` has the value `"federation_rule_workspace"`. The remaining two are `created_at` and `created_by_actor_id`.